Sam writes grant reports for a housing agency and has months of drafting conversations in the Claude desktop app. His administrator says a rule change will move him to a different organization in Claude for Government next week, and Sam is thinking about copying every conversation into documents beforehand.

The move gives him no reason to do that. The Claude desktop app stores conversations on each person's own device, so a move between organizations does not affect desktop chat history.

Sam will notice other effects. When a routing rule, the instruction that places matching people in an organization, moves him, his active sessions end. He loses his seat and role in the old organization, joins the new one as a User or in the role its group mappings give him, and is reseated according to its available seats. His account is kept.